The Regulatory Source Catalog for reg-feed-watcher, a skill in Anthropic's claude-for-legal regulatory-legal plugin, flags these US state bodies as HTML-only with no public RSS located: the Attorneys General of New York, Illinois, Colorado, Connecticut, Virginia and Massachusetts, and the New York Department of Financial Services (NYDFS). That finding reflects the catalog's URL check of May 2026. For the New York Attorney General it adds a workaround, noting that the monthly archive at `ag.ny.gov/press-releases-for-month` is structured enough to scrape.